**Questions a team asks before adopting Linked billing on Claude Platform**

Linked billing lets a customer link an organization to your app, after which Anthropic charges that organization for the Claude API requests you bill to it.

*How stable is it?*
Linked billing apps belong to Claude Platform OAuth, which is a Beta Service. It is prerelease software provided under your agreement with Anthropic. Endpoints, parameters and behavior may change while the beta lasts, and production use might not be a fit.

*Will Anthropic review our app?*
That depends on how your organization pays. If Anthropic invoices it for API usage, which is called invoiced billing, the app skips review. Otherwise Anthropic reviews the app when you publish it.

*Who can try the app before it is live?*
Only people on the app's **Test users** list, which has a maximum of 10 entries.

*The list is full. How do we swap someone out?*
Open the app's **Settings** tab in the Claude Console. If there are unsaved changes, click **Save changes** or **Discard** first, because removal of a saved test user is blocked until then. Delete the address from the list and confirm with **Remove**, which needs no further save. To add the replacement, enter their Claude account email address, click **Add**, and click **Save changes**.

*Does swapping have side effects?*
Yes. Each connection that the departing tester approved is ended. If the app is live and Anthropic is reviewing a change to it, a customer organization's connection can be among them.